The desktop extension allowlist on Team and Enterprise plans can gain entries after it is turned on, and members can then use the added extension from the directory in Claude Desktop. What happens to an existing copy depends on how it was installed. A copy from the directory that Claude Desktop had turned off comes back on the next time the app checks the allowlist, with no reinstall. A copy installed from an `.mcpb` file, the package for a local MCP server, must be installed again from the directory.